**Check for a `text` block before reading it**

A `text` block is not guaranteed in every Claude Opus 5.6 response. The case to handle is an answer given through a tool, such as a tool that messages the user. After your code returns the tool result, the model's next response might include no `text` block at all. Messages API code should test that the block is present and read it only then.